**Partial data in Claude for Manufacturing**

The Claude for Manufacturing plugin from Anthropic includes, in its shared file `absent-is-not-zero.md`, the instruction that "partial data is reported as partial." It applies when the export for one line or one system is missing. In that case a skill is told to report on the data that is there and to name what is not, and it must not let part of its output quietly shrink.